Homeowners using a renovation-estimate app often come back days later with a follow-up such as "what if we skip the skylight?" The developer currently stores each exchange in his own database table and pastes the whole thread into every new prompt.

Claude Managed Agents, in beta, has a resource for this: the session. A session is an instance of an agent running within an environment, and it maintains conversation history across multiple interactions. One session per renovation project would hold the thread that he has been assembling by hand.

A session does not define the agent or the environment. Both are created separately beforehand, and each session references one of each. In the Python SDK, given existing `agent` and `environment` objects:

```python
session = client.beta.sessions.create(
    agent=agent.id,
    environment_id=environment.id,
)
```

The homeowner's later questions go to that same session.